**Unlink on the User profiles page**

The User profiles page in the Claude Console offers **Unlink** in two spots: a profile's row menu, and the top right of that profile's own page. A user profile is the record in your organization that you created to link a customer. Either spot ends the profile's Linked billing connections to all of your apps, and test apps are included. Only members with the Admin role see the control. Linked billing runs on Claude Platform OAuth, a beta service whose behavior can change.